Grant writers at a nonprofit use a drafting assistant on `claude-opus-5-6`. One tool pulls years of donation totals from an old database and is slow. The developer would like Claude to carry on outlining the proposal in the meantime, but the assistant sits idle until the totals arrive.

The assistant is built on the SDK tool runner, the beta Claude Platform helper that automates the tool-calling loop, and with the runner Claude waits for each tool's result. The feature that matches the goal is async tools, part of the Messages API, which lets Claude keep working while a slow tool runs. The tool runner doesn't support it.

Using async tools means replacing the runner with a loop the developer writes by hand. The work the runner did automatically, running tools, handling the request/response cycle and managing conversation state, then becomes the application's job.